`FileParam::fromResource()`, from the class `Anthropic\Core\FileParam` in the Claude PHP SDK, wraps an open file handle and a content type for upload. Its result is passed as the `file` argument of `$client->files->upload()` when preparing a file for a Claude Managed Agents session. The upload returns an object whose `$file->id` is the file ID, the value later used to mount the file in a session.

```php
use Anthropic\Core\FileParam;

$csvPath = 'data.csv';
$file = $client->files->upload(
    file: FileParam::fromResource(fopen($csvPath, 'r'), contentType: 'text/csv'),
);
echo "File ID: {$file->id}\n";
```